**I just finished my first Contract Reasoning run in the Claude for Healthcare plugin. I assumed it would save a report file somewhere with all the details, but I can't find one. Did I miss it?**

You didn't miss anything, because the skill doesn't write a report file. Contract Reasoning gives you the plan and the answer in chat, and the record of the run goes into its local SQLite database. That record includes the findings, the citations, the judgment calls and the learned facts, and it stays queryable after the run through the `sql` tool of the plugin's local MCP server. Nothing else from the run is written. To see what sits behind an answer, query the database with `sql`.